**Verifying conditions with tools before a Claude Code hook decides**

Some hook decisions depend on looking things up first, for example reading files or searching them. Claude Code covers this with a handler that starts a subagent, which can call tools such as Glob, Grep and Read before it hands back its decision. The feature is still experimental, so its behavior may change. It is called an agent hook and is configured with `type: "agent"`.